Workflows and agents each supply something different to a Claude application. Workflows, which are predefined series of calls to Claude, give the predictability and reliability that most production applications need. Agents, in which Claude plans how to use a set of basic tools, give flexibility for scenarios where the exact solution path can't be predetermined.